**Our connectors re-list their tools mid-session, and sometimes a tool's definition changes under the same name. How do I stop that from invalidating thinking on Claude Opus 5.5?**

Look at the Claude API beta `inline-tools-2026-09-15`. Opus 5.5 has preserved thinking, where each thinking block's signature records the set of `tools` in the conversation that produced it, so changing that set counts as an edit. The beta gives you an append-only form, one that leaves what was already sent unchanged, for three cases: tools learned mid-session, same-name tool changes, and connectors that re-list. Your situation covers the last two. Check the platform pages for availability before building on it, and then measure it against your current scheme.